**Q: I've got two mystery credentials from our Managed Agents sandbox: one fires a Claude Code routine, the other looks like a normal key. Where do I get each owner's organization ID?**

Each one takes a different route in a Claude Managed Agents (beta) audit.

The routine token belongs to the claude.ai organization that owns the routine. Switch to that organization and read the **Organization ID** under claude.ai > Settings > Account, or ask the routine's owner. Don't send a test request with this token, because a valid request to a `/v1/claude_code/routines/` URL starts a run.

For the other key, make a Claude API call with it from outside the sandbox and inspect the response headers. The owning organization's ID is the value of `anthropic-organization-id`.